**Looking for a cheaper, fresher model with the same limits**

An engineering knowledge base answers long technical questions using Claude Mythos 5. The owner wants to trim spending and get more recent knowledge, but the product depends on very large prompts and long answers.

Claude Fable 5.2 is the model to compare. Prices are per million tokens (MTok):

| | Claude Fable 5.2 | Claude Mythos 5 |
| :-- | :-- | :-- |
| Input | $8 | $10 |
| Output | $40 | $50 |
| Reliable knowledge cutoff | June 2026 | January 2026 |

That makes Claude Fable 5.2 20% cheaper on both input and output, with a cutoff five months later. The limits match: each has a 1M-token context window and 128K tokens of maximum output. Both use always-on adaptive thinking, where the model decides how much to think, and both default the effort parameter that steers it to `high` on the Claude API.